Server-side fallback, requested with the `fallbacks` parameter, is one of the Claude features that Amazon Bedrock's `bedrock-runtime` endpoint does not support. Requests sent through its `InvokeModel` and `Converse` APIs should leave the parameter out. The replacement on this endpoint is the client-side fallback pattern, in which fallback is handled on the caller's side rather than by the server.